A legal-research company resells Claude-powered drafting tools to law firms, and one firm is leaving its premium tier. The developer needs to take that firm out of Enterprise Frontier Safeguards (EFS) on Claude Platform and wonders what to change first.

Ending EFS for a customer takes two moves in a fixed order. First, the platform moves the firm's traffic off EFS. Second, it removes the eligibility mark from the firm's user profile, which is the mark a platform sets to show that a customer is EFS eligible.

There is one exception. If the platform will serve the firm with zero data retention (ZDR), it skips the second move and leaves the mark in place. Deleting the user profile also removes the mark, so a profile that gets deleted needs no separate removal.